The nightly report at a property-management firm prints the time that Anthropic last examined the firm's bucket. For four days that date has stood still, while the bucket is listed as healthy and no alerts have come in.

A frozen date is the sign that Anthropic's daily check of customer-owned storage is reaching no result. In the response to `GET /v1/organizations/external_storage/{external_storage_id}` (Claude Admin API, header `anthropic-beta: efs-2026-10-01`), `status.last_checked_at` stops advancing and `status.healthy` keeps its old value. The organization webhooks (beta) events `external_storage.failed` and `external_storage.recovered` might both be missed until a check reaches a result again.

One possible cause is an IAM role that someone removed or changed. The developer should review the roles that grant Anthropic access to the bucket. The report can also flag a `status.last_checked_at` that no longer moves, whatever `status.healthy` says.